**Decision guide: who handles `pause_turn`, the tool runner or your code?**

The tool runner is a beta helper in the Claude API SDKs that drives the tool-use loop and calls your tool functions for you. A manual loop is one that you write yourself around the API request. With server-side tools such as web search, either approach can meet `stop_reason: "pause_turn"`, an unfinished turn that needs another request. Who sends that request depends on your setup.

| Your setup | What happens on a paused turn | What to do |
|---|---|---|
| Python tool runner, `anthropic` 1.1.0 or later | The runner resumes it | Allow for resumes in `max_iterations` |
| TypeScript tool runner, `@anthropic-ai/sdk` 0.121.0 or later | The runner resumes it | Allow for resumes in `max_iterations` |
| Python or TypeScript tool runner on an earlier release | The runner ends and returns the paused turn as its final message, with no error | Handle `pause_turn` in a manual loop |
| Manual loop that already appends the response and resends | Your loop resumes it | Add no separate resume block, and cap the resumes |
| Manual loop with no handling | Nothing resumes it | Add a capped resume step, for example five attempts |

On the newer runners, every automatic resume counts as an iteration against `max_iterations`.

A second question can settle the choice regardless of version: do any tools have side effects? The runner executes a tool function whenever Claude requests it. For tools that send email, modify a database or make financial transactions, validate the inputs and require human approval for destructive operations. The manual loop is the recommended place for that approval, checked inline before the function is called. An application already built on the runner gates in the way its SDK supports.